A sales rep named Omar chats with Claude one-to-one in Slack and wants it to draw on the tools he uses personally, so he emails his admin asking for them to be switched on. The choice is his to make on his own account. With Claude Tag, the product that runs Claude in Slack, each person controls their personal tools from the **Your connectors** page on their own claude.ai account, at `claude.ai/customize/connectors/yours`. A connector here is one of Omar's personal tools made available to Claude.

What he sets on that page decides which personal tools apply in two places: his one-to-one DMs with Claude, and his own tasks in a channel. A teammate who wants the same thing opens the Your connectors page on her own claude.ai account and makes her own selection.